# Design note: how bucket ownership shapes an EFS launch

On a platform offering Enterprise Frontier Safeguards (EFS) for Claude, either the platform or the customer holds the storage bucket. That one fact determines both the route for requests and the test that confirms the setup.

| | Platform holds the bucket | Customer holds the bucket |
| --- | --- | --- |
| Route | The workspace with EFS on | The customer's linked workspace |
| Check | Look for new objects in the bucket | The check for a linked workspace |

With a platform-held bucket, on Amazon S3 or Cloud Storage, success looks like new objects under `slab/` or `safeguards-data/slab/`. Real traffic starts 10 minutes after the first of them appears. An exception applies when a different workspace already sends data to the same bucket, and in that case the "Check your setup" part of the EFS setup guide is the test to follow.

Logging is the same on both routes. Each response that has a `msg_...` message ID gets a log entry pairing that ID with the customer's user profile ID, the identifier of the record that represents the customer. Those entries can help connect Safety Cases and Access Transparency records to a customer.

Customers who apply directly to Anthropic add a timing rule. The platform serves such a customer as one without EFS until the last onboarding step. If the platform's offering is non-promptable, it determines which customers it can serve with EFS before any links are sent.